**I pay for a Claude subscription, so why is Claude Code throwing authentication errors? I do have an old API key in my shell, but surely the subscription wins.**

It doesn't. With `ANTHROPIC_API_KEY` set in your environment, Claude Code uses that key once you've approved it, even though your subscription is active. If the key belongs to a disabled or expired organization, authentication can fail.

Clear the variable to fall back to your subscription:

```bash
unset ANTHROPIC_API_KEY
```

Then run `/status` in Claude Code to confirm which method is active. When both a login and an API key are configured, `/status` marks the one that isn't being used.